A language-learning app sends short vocabulary drills to Claude Haiku 5.5 and long essay reviews to Claude Opus 5.6, both on the Claude API. Its developer picks the model by dividing the character count by a fixed number, and the guess keeps misjudging prompt size.

Token counting replaces that arithmetic: it returns the number of input tokens in a message before the message is sent. On the Claude API it is available through the Messages API for all models, so the same call serves both sides of the router. The count uses the tokenizer of the `model` passed in. With the Python SDK:

```python
import anthropic

client = anthropic.Anthropic()

for model in ["claude-haiku-5-5", "claude-opus-5-6"]:
    response = client.messages.count_tokens(
        model=model,
        messages=[{"role": "user", "content": "Review this Spanish essay: ..."}],
    )
    print(model, response.json())
```

Each response reports `input_tokens`, an estimate that can differ slightly from actual usage.